**Q: Which database do I need to install for the documents in the Claude Academy MCP chatbot?**

None is required. In the CLI chatbot project from Claude Academy's course "Building with the Claude API", all documents are stored in memory for simplicity. They are document.pdf, spreadsheet.xlsx, report.txt and spec.md. The Model Context Protocol (MCP) server that you build in the project provides two tools for them: one reads a document's contents, and the other updates a document. Those two tools do not exist yet when you first run the starter project, because writing them is part of the course work that follows setup.